**Design note: a long-running browser agent on Claude Sonnet 5.6**

**Purpose.** The agent visits many public product pages and records their prices. It uses the Claude API's browser use tool, `browser_toolset_20260801`, with Claude Sonnet 5.6.

**Who runs the browser.** Our service does. Browser use is a client-side tool, so Claude requests actions and our application owns the browser and performs them.

**Script execution.** Some pages need `javascript_exec`, a member of the browser toolset. Code run through it has the page's full privileges, so we allow it only in sessions that contain no credentials. These price-collection sessions never sign in, and our executor implements the member, so the tool entry enables it:

```json
{"type": "browser_toolset_20260801", "configs": {"javascript_exec": {"enabled": true}}}
```

**Transcript growth.** Each visit adds tool results that are irrelevant once the price has been recorded. We plan to use context editing (beta `context-management-2025-06-27`), which clears stale tool results and thinking blocks as an agent accumulates turns. It suits this case because old outputs lose their value, while the structure of the conversation is worth keeping.

**Risk from clearing.** Claude Sonnet 5.6, like Claude Opus 5.6, is not warned before context editing clears tool results. A price that exists only in an old result could disappear before it is stored. Before launch we will test that Claude Sonnet 5.6 writes prices to memory in time. For a tool whose results must stay in the transcript, the alternative is to list it in `exclude_tools`.